During a holiday sale, the support lead at a toy shop, Renata, has five agents and a queue that grows by the minute. Some chats clearly need a person to step in, and she is reading each one to decide who should take it.

A skill named `chatway-smart-routing`, included in the WooCommerce Customer Support by Chatway plugin for Claude, handles both halves of that chore. It identifies the Chatway conversations that require human assistance, and it routes them to the right support agents. Its intended uses are support escalations, live chat handoffs, ticket assignment and helpdesk routing.

Renata's queue calls for live chat handoffs and ticket assignment, two uses on that list. She can ask Claude to find the conversations needing a human and route them to her agents.